If the description of an outcome in Claude Managed Agents asks for one thing and the grading rubric demands something contradictory, the rubric does not apply to what the agent delivers. In that situation, and others where rubric and deliverables do not match up in this way, the session moves to `idle`. The beta reports it through the `span.outcome_evaluation_end` event, whose `result` is `failed`.